Five unit tests were the only offline coverage for calling `diagnostics` as a tool in the support-desk example of anthropics/single-agent-loop-kit, and no model exercised that path before the paid as-tool run. The tests ship inside `as-tool-diagnostics.diff`. Applying the diff and running offline does not try the new tool, because device tasks keep taking the old route. The cause is a set of router rules that recognize nothing but `delegate`, which belong to the example's offline stand-in.